Four words in the Claude Console sidebar settle a debate at a wedding-planning startup. Two engineers want their seating-chart assistant's stored data encrypted with a key from the company's AWS account, and they disagree over which instructions apply. The sidebar says **Account managed by AWS**.

That label means the organization follows the customer-managed encryption keys (CMEK) setup for Claude Platform on AWS. CMEK is the optional feature in which Anthropic encrypts certain data at rest with a key the customer holds. Claude Platform on AWS does use AWS KMS, but its setup is separate from the general AWS KMS one, which serves Claude Platform and Claude Enterprise.

The person doing the work needs the Admin role on Claude Platform on AWS. An eligible organization has CMEK turned on through its Anthropic account team.